On a train, a consultant signs in to Claude for Intune on her iPad. It seems to succeed, then the sign-in screen returns with "Couldn't sign in with Microsoft. Something went wrong." Claude for Intune is the managed version of Claude for iOS for Enterprise organizations using Microsoft Intune.

If this happens a single time, she should try again on a stable connection. If it happens on every attempt, the fix lies in her company's Intune or Microsoft Entra setup, so an admin has to act. There are two causes to examine. Most often, no Intune app-protection policy applies to the employee. Less often, admin consent, the approval that an Entra tenant admin grants for the app, is missing. The admin should check both, because correcting one can expose the other.